Engineers at an architecture studio say that attaching drawings in Claude has started to stall. The IT manager wants to see how uploads are checked, up to what size, and for how long.

Inference hooks pass prompts and files, or their details, to the organization's endpoint for a verdict. The Compliance API feed (`GET /v1/compliance/activities`) logs each configuration change as `inference_hooks_config_updated`, and these fields cover files:

- `validate_file_uploads`: whether uploads are validated.
- `send_file_content`: whether the endpoint gets file content as well as metadata.
- `file_upload_max_bytes`: the file validation size limit, in bytes.
- `file_upload_verdict_timeout_ms`: milliseconds an upload waits for the verdict.

Each is null or absent when a save left the setting out and it is not available to the organization. On the record written when Inference hooks was turned on, which sets `enabled` to false, each is null or absent unless file validation was on.